A week in which competitors did little gets three unpadded lines in the growth brief from Anthropic's Small Business plugin, on the reasoning that this honesty makes an eventful week "land hard." Material changes are the only ones passed along, every item carries a date, and what was observed is labeled apart from what was inferred. Responding with a price move or campaign is left to the owner, with no action taken on the findings. These instructions to Claude come from the `marketing-monday` skill.